After moving to a new laptop, Rashid finds Claude Code acting oddly and cannot tell whether the install, a settings file, or the project's `CLAUDE.md` is at fault. He has been renaming files one at a time to isolate the cause.

The bundled `/doctor` skill, also reachable as `/checkup`, runs a setup checkup. It diagnoses installation, settings, extension, and `CLAUDE.md` problems, then proposes fixes that Claude applies only after he confirms.

```
/doctor
```

If his real concern is the instructions he has written for Claude, the `prompt-audit` subcommand audits those instead of running the checkup, and it accepts an optional path:

```
/doctor prompt-audit
```

The full form is `/doctor [prompt-audit [path]]`. The `prompt-audit` subcommand requires Claude Code v2.1.283 or later.